To check the `status`, `usage` or `stats` of a single subagent's thread in a multiagent session on Claude Managed Agents (beta), fetch the thread object itself. A session thread is a per-subagent event stream, and its object also holds a `parent_thread_id` and an `agent` snapshot. The request needs both the session ID and the thread ID, as in `GET /v1/sessions/{session_id}/threads/{thread_id}`. This operation is called GetThread.